**Q: Half our services run on Claude Fable 5.1 and the rest on an Opus model. Do I need two different upgrade references to get everything onto Claude Fable 5.2?**

One is enough. The Claude Fable 5.2 migration guide covers both of your starting points: what changes when you move from Claude Fable 5.1, and what changes when you move from a Claude Opus model. Follow the matching path for each service. Whichever model you come from, check a few rules of `claude-fable-5-2` as you go. Adaptive thinking is always on, the `tool_choice` types `any` and `tool` return a 400 error, and `temperature`, `top_p` and `top_k` should be omitted.